The error handler in a fitness-coaching app files every HTTP 400 from the Claude API under "malformed request." One evening it files thousands, although no code has changed.

The company had set its own monthly spend limit, and usage reached it. When a self-set spend limit is hit, requests fail with HTTP 400 and error type `invalid_request_error`. The message states when access resumes. Raising or removing the limit under Spend limits in the Claude Console restores access sooner, so the handler should read the message and alert whoever owns the budget.

Engineers at the same company who use Claude Code may see something different. Limits on the Claude Code workspace are checked separately, and Claude Code requests over that workspace's limit can instead receive a 429 response that carries a `retry-after` header.